A sales director is evaluating a hosted agent service and has a habit of asking every vendor the same question: does the company rely on its own product for work like his, handling the prospects who come to it?

For Claude Managed Agents, Anthropic gives a direct answer. It states that its own sales team runs its inbound on Managed Agents, the suite of composable APIs for building and deploying cloud-hosted agents that Anthropic announced on April 8, 2026. The statement accompanies Anthropic's examples of outside teams building on the product, namely Notion, Rakuten, Asana, Vibecode and Sentry. The director can note it as Anthropic's own claim about its internal use in sales.